**Using the Claude Code extension in VS Code. How do I enable Remote Control, and where's the QR code the terminal version has?**

Type `/remote-control` or `/rc` in the extension's prompt box. While the feature is on, a **Remote Control** indicator appears in the prompt box footer. After the session connects, clicking that indicator takes you directly to it. The session URL is also posted in the conversation, and the session shows up in the list at claude.ai/code. Running `/remote-control` again disconnects.

You won't find a QR code, because the VS Code command doesn't display one. It differs from the CLI in naming as well: it accepts no name argument, and the session title is derived from your conversation history or first prompt.